Each cell of the plan comparison in the ACME Mobile storefront takes its content from products that the session has already seen, together with the subscriber's own plan and usage. That comparison is `present_plan_comparison`, registered by `api/plan_matrix.py`. The merchant portal of the same anthropics/commerce-agents telecom demo has its own presentation, built from `plan_mix_rows`: it is called `present_plan_mix`, and `api/plan_mix.py` registers it.